Before shipping code that depends on diagnostics about Claude's cache on Microsoft Foundry or Claude Platform on AWS, test it, because the docs page for the feature names neither platform. Vertex AI and Amazon Bedrock do not support it at all. The only confirmed home is the first-party Claude API, where it is generally available, needs no beta header, and is switched on by including a `diagnostics` object. The feature's name is cache diagnostics.